# Worked example: pricing 1,000 images on two Claude models

A team wants an input-cost estimate for sending 1,000 photos to the Claude API, using either Claude Haiku 4.5 or Claude Opus 5.6.

**Step 1: count visual tokens.** A visual token is one 28×28-pixel patch of an image. The count is `⌈width / 28⌉ × ⌈height / 28⌉`, with each quotient rounded up. For 1000x1000 px, 1000 / 28 rounds up to 36, and 36 × 36 = 1,296. A 200x200 px thumbnail gives 8 × 8 = 64.

**Step 2: find the resolution tier.**

| Tier | Models | Max long edge | Max visual tokens |
| --- | --- | --- | --- |
| High-resolution | Claude 4.7 and later | 2,576 px | 4,784 |
| Standard | All others | 1,568 px | 1,568 |

Claude Opus 5.6 is high-resolution and Claude Haiku 4.5 is standard. The higher tier applies automatically, with no beta header or client opt-in.

**Step 3: check for downscaling.** An image over either limit shrinks to the biggest size that fits, keeping its aspect ratio, which puts a ceiling on tokens. A 1000x1000 px photo fits both tiers unchanged. A 1920x1080 px photo stays intact on the high-resolution tier at 2,691 tokens, but drops to 1456x819 px and 1,560 tokens on the standard tier.

**Step 4: multiply by the input price.** The 1,000 photos total 1,296,000 tokens.

- Claude Haiku 4.5, at $1 USD per million input tokens: about $1.30 USD.
- Claude Opus 5.6, at $4 USD per million input tokens: about $5.18 USD.

**Variation.** Suppose the photos are 3840x2160 px and go to Claude Opus 5.6. Each is reduced to 2576x1449 px, or 92 × 52 = 4,784 tokens. The set totals 4,784,000 tokens and costs about $19.14 USD.